**The list of top-level fields for a Claude Managed Agents agent has no `effort`. Is effort just not configurable there?**

It is configurable, one level down. The agent's `model` field takes either a bare model ID string or an object, and the effort level is set through the object form:

```json
{
  "name": "code-reviewer",
  "model": {"id": "claude-opus-5-6", "effort": "high"}
}
```

Five level names exist: `low`, `medium`, `high`, `xhigh` and `max`. If your agent currently has `"model": "claude-opus-5-6"`, convert it to an object with the ID under `id`. Be aware that a session overriding `model` doesn't inherit this level, since the override replaces the whole object.